# Comparing the Three RBAC Group Member Endpoints in the Claude API

The Claude API's organization endpoints include three operations for working with the members of an RBAC Group. One reads membership and two change it. All three paths begin with `/v1/organizations/rbac_groups/{rbac_group_id}/members`, where the `{rbac_group_id}` placeholder identifies the group.

| Endpoint | Method | Path | Purpose |
|---|---|---|---|
| List RBAC Group Members | GET | `/v1/organizations/rbac_groups/{rbac_group_id}/members` | List members of an RBAC Group |
| Add RBAC Group Member | POST | `/v1/organizations/rbac_groups/{rbac_group_id}/members` | Add a User to an RBAC Group |
| Remove RBAC Group Member | DELETE | `/v1/organizations/rbac_groups/{rbac_group_id}/members/{user_id}` | Remove a User from an RBAC Group |

## Where the paths differ

Listing and adding share an identical path, so the HTTP method alone separates them. A GET request to that path returns the group's members, while a POST request to it adds a User. Removal is the only operation of the three with a longer path: it appends a `{user_id}` segment that names the User being taken out of the group, and it uses DELETE.

## Where the restriction applies

Some groups are provisioned by an identity provider, and these groups have the source type `"scim"`. The membership of such a group cannot be modified via the API. This limit is attached to both of the operations that change membership, Add RBAC Group Member and Remove RBAC Group Member. For a `"scim"` group, the API therefore offers neither a way to put a User in with POST nor a way to take a User out with DELETE.